Rosa digitizes handwritten recipe cards for a community cookbook. After transcription she wants a title and an ingredient list for each card, and her regular expressions keep breaking on prose replies. She has no function that needs running.

Tools in the Claude Messages API (beta `POST /v1/messages`) serve two purposes: workflows that run client-side tools and functions, and more generally any case where a developer wants the model to produce a particular JSON structure of output. Rosa's job is the second. She defines a tool whose `input_schema` describes her record, then reads the `input` of the `tool_use` block in the response. Returning a `tool_result` is optional.

```json
{
  "name": "record_recipe",
  "description": "Record the title and ingredients of one recipe card.",
  "input_schema": {
    "type": "object",
    "properties": {
      "title": {"type": "string"},
      "ingredients": {"type": "string"}
    },
    "required": ["title", "ingredients"]
  }
}
```